Ingrid's logistics company uses Claude Platform on AWS. She has temporary AWS credentials in her shell and must mark a customer's record as suspended, but the snippet a friend sent her uses a bearer API key and `api.anthropic.com`.

On Claude Platform on AWS, the Update User Profile endpoint has a regional host, and the curl request is signed with AWS credentials through `--aws-sigv4` and `--user`. It also sends the session token and the workspace ID as headers. `$USER_PROFILE_ID` is the `uprof_...` ID of the user profile, the record of an entity that her platform serves:

```bash
curl https://aws-external-anthropic.$AWS_REGION.api.aws/v1/user_profiles/$USER_PROFILE_ID \
    -H 'Content-Type: application/json' \
    -H 'anthropic-version: 2026-10-21' \
    --aws-sigv4 "aws:amz:$AWS_REGION:aws-external-anthropic" \
    --user "$AWS_ACCESS_KEY_ID:$AWS_SECRET_ACCESS_KEY" \
    -H "x-amz-security-token: $AWS_SESSION_TOKEN" \
    -H "anthropic-workspace-id: $ANTHROPIC_AWS_WORKSPACE_ID" \
    -d '{"external_user_details": {"account_status": "suspended"}}'
```

The POST changes only the fields that it sends.